# Code review: an `env` block for Claude Code

A teammate proposed this `~/.claude/settings.json`. Claude Code applies the variables under `env` every time `claude` runs.

```json
{
  "env": {
    "ENABLE_PROMPT_CACHING_1H_BEDROCK": "1",
    "FORCE_PROMPT_CACHING_5M": "1",
    "DISABLE_AUTOUPDATER": "1",
    "FORCE_AUTOUPDATE_PLUGINS": "1",
    "HTTP_PROXY": "http://proxy.example.com:8080",
    "MAX_THINKING_TOKENS": "500"
  }
}
```

**`ENABLE_PROMPT_CACHING_1H_BEDROCK`: rename.** This variable is deprecated, and `ENABLE_PROMPT_CACHING_1H` replaces it. The old name also does nothing in Claude apps gateway sessions, even if the gateway routes to Amazon Bedrock.

**`FORCE_PROMPT_CACHING_5M`: conflicts with the intent above.** It forces the 5-minute prompt cache TTL (time to live) even where a 1-hour TTL would apply. It wins over `ENABLE_PROMPT_CACHING_1H`, `CLAUDE_CODE_PROMPT_CACHE_TTL`, `CLAUDE_CODE_SUBAGENT_PROMPT_CACHE_TTL`, and the `promptCacheTtl` and `subagentPromptCacheTtl` settings. After the rename, this file would still get 5 minutes. Remove this line if you want one hour, and note that 1-hour cache writes are billed at a higher rate.

**`FORCE_AUTOUPDATE_PLUGINS`: fine if deliberate.** Plugins will keep auto-updating although `DISABLE_AUTOUPDATER` has turned off the main auto-updater.

**`HTTP_PROXY`: possibly incomplete.** It names the HTTP proxy server for network connections. The HTTPS proxy server is given by a separate variable, `HTTPS_PROXY`, so add it if you have one.

**`MAX_THINKING_TOKENS`: below the floor.** This is a fixed extended thinking budget for models that aren't using adaptive reasoning. Claude Code holds it between 1,024 and one token below the request's max output tokens (see `CLAUDE_CODE_MAX_OUTPUT_TOKENS`), so 500 is out of range. Unset, the upper limit is used. If the aim is no thinking, `0` turns it off on the Anthropic API for models that allow it.